Halfway through a busy shift, a tooling engineer asks Claude to run variants of a fixture plate, forgetting that he closed the file before lunch. He expects Claude to find some other way to carry on.

The CAD adapter of the Claude for Manufacturing plugin tells Claude to do otherwise: if the needed Fusion document is not open, "say so and stop". The adapter describes the situation as a precondition that isn't met yet, and explicitly not as a degradation to work around. The reason lies in how the backend connects. It acts only on a design already open in the Fusion desktop app on the user's machine and has no server-side fetch path. The engineer meets the precondition by opening the fixture plate's document in the desktop app.